Some Claude Messages API responses may report `priority` in `usage.service_tier` while others from the same busy minute do not. This is expected when an organization runs past the input or output tokens per minute that it committed to, because the API then automatically serves the excess at standard tier, the default best-effort tier. The behavior is the fallback built into Priority Tier, a legacy service tier open only to holders of existing commitments, which Anthropic no longer sells.